**Watching an agent run live with read-only access**

Support engineers at a wedding-planning service want to follow an agent's progress as it happens, so a developer has been forwarding activity into a chat channel. A direct read is simpler.

On Claude Models on Google Cloud (Anthropic managed), the Google Cloud IAM permission `sessions.get` authorizes reading a session together with its event history, event stream, resources and threads. The live view uses these routes:

```
GET /v1/sessions/{session_id}/events/stream
GET /v1/sessions/{session_id}/threads/{thread_id}/stream
```

Past activity comes from `GET /v1/sessions/{session_id}/events` and `GET /v1/sessions/{session_id}/threads/{thread_id}/events`, under the same permission.

The predefined read-only role `roles/claude.viewer` holds `sessions.get`, as do `roles/claude.user` and `roles/claude.admin`. The developer should know how far that grant reaches: an engineer given Viewer can read the full event history of every session, including sessions that the engineer never planned to watch.